**The Client secret field**

**Client secret** is an OAuth field of a Claude Desktop managed MCP server. A secret should be added only when the identity provider refuses sign-in without one. The Enterprise Admin Console stores a value in this field solely for a Google OAuth client of the **Desktop app** type, and three conditions must hold:

- The value begins with `GOCSPX-`.
- **Authorization server** is exactly `["https://accounts.google.com"]`.
- **Tenant ID** is empty.